**Outputs of the Claude Code Base Action**

`conclusion`, `execution_file`, `structured_output` and `session_id` are the four outputs of the Claude Code Base Action (`anthropics/claude-code-base-action@beta`). `conclusion` reports the execution status of Claude Code as either 'success' or 'failure'. `execution_file` is the path to the JSON file that contains the Claude Code execution log. `structured_output` is a JSON string of structured fields tied to `--json-schema`, and `session_id` identifies the Claude Code session.